**Which API carries budgeted thinking on the cloud platforms?**

*I assumed each provider would expose Claude's `budget_tokens` option through some different Claude API. Do I need to learn one per cloud?*

That assumption is off. Extended thinking, the deprecated mode set with `thinking.type: "enabled"` and `budget_tokens`, is listed under one API everywhere it is supported: the Messages API. This holds for the Claude API, both Amazon Bedrock variants, Claude Platform on AWS, both Claude Models on Google Cloud offerings and both Microsoft Foundry hosting options. What differs between platforms is the set of models and whether each is available or deprecated. Managed Agents doesn't accept a budget at all; there you set effort on the agent's model.